# Review comments on a draft helpdesk article about Claude for M365 local data

> "Local data follows our organization's custom retention settings."

Incorrect. Claude for M365 does not inherit those settings, and administrators have no retention window to configure. Apart from the sensitivity label list, nothing expires by age. If policy calls for a limit, point readers to the device profile lifecycle, such as reimaging or roaming-profile cleanup.

> "Signing out of Claude for Outlook removes only chats."

The list is longer. A sign-out or an account switch deletes saved Outlook conversations and their attachments. It deletes the writing style guide, scratchpad, saved edits to drafts, and draft preferences in `claude-mail-style`. It also clears the Writing style field's text, the text Claude added to the Outlook Instructions field, and everything in `claude-office-snipped-results` except the time of that deletion.

> "Switching accounts deletes Outlook data in every deployment."

Add the conditions. On a third-party platform connection, meaning the organization's own Vertex AI, Bedrock, Azure, or gateway endpoint, signing out is the only such trigger. The exception is an organization that manages the add-in from the Enterprise Admin Console, whose members are subject to both sign-out and account switch. Claude for Government deletes this data on sign-out only.

> "'Delete what Claude has learned about my writing' never affects colleagues on a shared browser profile."

Only partly true. This Claude for Outlook action leaves data stored under another user's key. However, all users of the profile share the Writing style and Instructions fields, so both change for everyone. Data saved while the add-in had no per-user key is deleted as well, since it may belong to the person deleting.